`client.beta.files.download(id)` is the SDK method for the Download operation of the Claude Platform Files API. It fetches the content of the file identified by `id` and returns a `Response`. The HTTP equivalent is `GET /v1/files/{id}/content`. In Claude Managed Agents, it retrieves files that the agent wrote to `/mnt/session/outputs/`. A TypeScript call:

```ts
const response = await client.beta.files.download(id);
```